The setup stage of the career exploration exercise in Claude Academy's "AI in career planning" lesson (AI Fluency for Students course) opens the conversation with Claude or another AI in three steps. The student shares their academic background and any work experience. They explain that they are exploring career options and want help researching and reflecting. They also emphasize that they want to discover what is right for them, not have the AI decide.